An IT administrator at a small agency is asked to prepare the design team's Macs so that Claude can work with their Sketch files. He wants to know whether there is a separate server program to obtain and where that program would run. The Sketch listing on the Claude marketplace answers both questions. The Sketch MCP server, which lets users explore, edit and export their designs with Claude, is built in to the Sketch Mac app. It runs locally on the user's device and works with any open document. For the administrator, this means the server arrives as part of the Sketch Mac app itself, and each designer starts it on their own machine while Sketch is running with a document open.